# Images as Input in the Claude Messages API

Vision, in the Claude API, means giving Claude an image as part of a message. A text-only user message can carry a plain string in `content`. A message with an image uses a list of content blocks, where each block is a dictionary with a `type`. An image block has the shape `{"type": "image", "source": {...}}`, and it travels alongside a text block that holds the question, such as `{"type": "text", "text": "What's in this image?"}`. Anthropic's Python SDK examples put the image block first and the text block second.

The `source` object says where the picture comes from, and it comes in two kinds:

- `"type": "base64"` carries the image bytes inline, encoded as a base64 string. It suits a file on the local disk.
- `"type": "url"` points to an address. It suits an image that is already hosted online.

The URL form is the shorter one, because the caller never opens or encodes a file. Its `source` holds only the type and the `url`:

```python
import anthropic

client = anthropic.Anthropic()

response = client.messages.create(
    model="claude-opus-5-6",
    max_tokens=16000,
    messages=[{
        "role": "user",
        "content": [
            {
                "type": "image",
                "source": {
                    "type": "url",
                    "url": "https://example.com/image.png"
                }
            },
            {"type": "text", "text": "Describe this image"}
        ]
    }]
)
```

The word `type` appears at two levels here. On the block it is `"image"`, which identifies the content. Inside `source` it is `"url"` or `"base64"`, which identifies how the image is delivered.